Halfway through diagnosing a faulty brewery chiller, a maintenance agent needs new instructions and a parts-ordering tool. Its developer normally copies the conversation, edits the copy, and carries on. This agent, though, runs on a model with preserved thinking, and earlier replies contain thinking blocks.

In message threads (beta, header `message-threads-2026-08-12`), the server keeps the conversation, and `system` and `tools` can't change once the thread has a response. Forking with `thread.fork()` and updating the fork before its first turn is one usual way around that, but a fork keeps the thinking blocks, so it's the wrong method on such a model.

The right sequence uses the SDK helper's params. Read `thread.params`, set the new `system` or `tools`, leave the thinking blocks out of `messages`, and pass the result to the method that creates a helper. Outside Ruby, pass the request options again too.